**Donor thank-you letters with /donor-and-funder-relations**

The `/donor-and-funder-relations` skill in Claude for Nonprofits, used in Claude Cowork, writes thank-you letters to donors. Share this year's gift records, and Claude writes each letter with the amount, date, and purpose of that donor's gift. Claude then lists the letters that need a closer look. Read the ones on that list first when you review the batch.